Reviewing a teammate's pull request, Tomás notices that the code answers the server's periodic "are you still there?" ping on only one of the two connections to a Zoom meeting stream. He wonders whether the other connection has its own kind of ping.

It uses the same one. In the manual WebSocket example of the Zoom plugin's RTMS skill (anthropics/knowledge-work-plugins), Zoom RTMS heartbeats share message types across the signaling WebSocket (control) and the media WebSocket (data). On either socket the server sends `msg_type` 12, KEEP_ALIVE_REQ, as the ping, and the client replies with `msg_type` 13, KEEP_ALIVE_RESP, as the pong. The example therefore handles case 12 in both message handlers and replies on the socket the ping came from. The media side reads:

```javascript
mediaWs.send(JSON.stringify({
  msg_type: 13,               // KEEP_ALIVE_RESP
  timestamp: msg.timestamp
}));
```